Model access in every region of a cross-region inference profile is a prerequisite for some Bedrock setups: access to the Claude models must be both requested and granted in all the regions the profile uses. The condition applies to certain models only, namely those for which AWS Bedrock automatically uses a cross-region inference profile. This warning comes from the cloud providers documentation of Claude Code Action, the GitHub action published as `anthropics/claude-code-action`.